**Reviewing what Claude changed in a Cowork project**

*I'm used to reviewing diffs. Is there an equivalent for a Cowork project's folders, and can I see memory edits too?*

Both exist where an organization deploys Claude Desktop with its own model provider and has turned on the project coordinator. To see what Claude changed in the project's folders, type this in the thread:

```
/diff
```

Memory changes have their own notice. When Claude adds to the index of the project's memory, or changes something in that index, the thread says **Updated project memory**. Select that notice to view what changed.